Linking a GitHub organization to a Claude organization for Claude Tag requires one person with two roles: owner of the GitHub organization and Owner in the Claude organization. Anyone who isn't a GitHub organization owner can pass the request on. In the **GitHub** section of **Organization settings > Git providers**, click **Not the GitHub owner? Send instructions**, then click **Copy message** in the dialog to copy a request for someone who is an owner.